`No files were restored` is an error that Claude Code prints after a `/rewind` code restore. It appears when the restore fails on at least one file and restores no files at all. The parenthesis gives the two possible causes: the backup is missing, or Claude Code could not update the file.

```text
Failed to restore the code:
No files were restored: 1 file failed (backup missing, or the file could not be updated)
```

It differs from `Restored the code, but skipped N files`, which is a warning that Claude Code skipped some paths.